**We're about to build an internal tool on the Claude Code routines `/fire` endpoint. How stable is it, and will a breaking change take us down overnight?**

Treat it as a preview API with a migration window. The `/fire` endpoint, which triggers Claude Code cloud scheduled tasks (formerly routines), ships under a dated beta header:

```text
anthropic-beta: experimental-cc-routine-2026-04-01
```

While the feature remains in research preview, the request and response shapes, the rate limits and the token semantics can all change. Breaking changes arrive behind new dated versions of the beta header, and the two most recent previous versions go on working so that callers have time to move. Plan to update the header and your integration as new versions ship, since the compatibility window covers those two earlier versions.